**Everyone says a cache breakpoint covers what comes "before" it. Before in what sense? My tools, system prompt and messages are separate parts of the request.**

Claude processes the components of an API request in a fixed order: tools first, then the system prompt, then messages. "Before" follows that sequence. In prompt caching, a cache breakpoint is a `cache_control` field on a block, and Claude caches the work up to and including it.

A breakpoint on your last tool definition therefore covers the tools but not the system prompt or messages. One on the system prompt covers the tools as well, and one in a message covers the tools, the system prompt and the earlier messages. Knowing this order helps you place breakpoints effectively.